A freelance wedding photographer named Kwame, based in the US, has a shoot in a city he has never visited. He needs a room near the venue, because he will be carrying heavy gear early in the morning. He also has to pick between several possible flights.

Two abilities of the Expedia plugin for Claude address his situation. For lodging, it lets him search hotels by destination and dates and see them on a map, so he can judge by eye which ones sit close to the venue. For air travel, it lets him compare flight options side by side.

Kwame searches with the city as the destination and the nights of the shoot as the dates, looks at the mapped hotels, and then sets the flights next to each other. The plugin is currently available for travelers in the US.